**Q: We want to stop certain model switches in Claude Code through a managed plugin. Is that block guaranteed to hold?**

PreModelSwitch hooks are the mechanism. You or your organization configure them, they run before a requested switch applies, and they can block it or ask the user to confirm.

The block isn't guaranteed if loading fails. When a managed plugin or its hooks fail to load, users can still switch models. That plugin's PreModelSwitch hooks don't run, so a switch one of them would have stopped can go ahead. Any other PreModelSwitch hooks that did load keep running and can still block the switch. Load failures can be checked by running `/plugin` and opening the **Errors** tab.